**Fastest way to jump from the canvas to the properties panel in Claude Design?**

*Keyboard only, please. Does the same thing work in Claude Slides?*

Use F6, and it works in both. The Claude Slides and Claude Design editors are divided into areas, such as a toolbar, the slide or the canvas, and the properties panel. F6 moves to the next area, and Shift+F6 moves to the previous one, so press whichever direction you need until you land on the properties panel. Cmd+F6 (Ctrl+F6 on Windows) works in place of F6, with or without Shift, which helps in browsers that keep F6 for their own toolbars. F6 moves among the editor's areas, while Tab and Escape move you between the conversation and the artifact panel.